Finding every deletion in a Claude Managed Agents memory store (public beta) does not require reading its whole history. Each change to a memory, a stored text file, leaves an immutable memory version labeled as one of three kinds: `"created"`, `"modified"` or `"deleted"`. That label is the `operation` field, and the version listing accepts it as a filter. In the Python SDK:

```python
deletions = client.beta.memory_stores.memory_versions.list(store.id, operation="deleted")
for v in deletions:
    print(v.id)
```

Swapping in either of the other two values shows only new memories or only edits.